Each workspace on Claude Platform on AWS gets its key individually, and the choice is permanent. On the Data retention page of the Claude Console, pick the workspace from the top dropdown, choose the key in **Encryption key**, and click **Save**. A checkbox asks you to confirm you have read the CMEK documentation; select it and click **Confirm**, after which **Workspace settings updated.** appears. Those clicks attach a key for customer-managed encryption keys (CMEK).